**Seeing a waiting call and answering it without an SDK handler**

While trying out an agent whose `bash` tool is under `always_ask`, you may prefer to read each paused call and decide on the spot. Claude Managed Agents (beta) supports that from a terminal: the waiting call is displayed, you choose allow or deny, and the `user.tool_confirmation` event goes out with your choice. The command that provides this is `ant beta:sessions connect`.